**Who sees a deck or dashboard right after Claude makes it**

Right after you ask Claude for a slide deck, a dashboard, or a document, the result is visible to you alone. Claude calls these creations artifacts, and every artifact begins as private to its maker. When you want colleagues or others to open it, you can then share the artifact with them.